# Self-test: name the exception (Anthropic TypeScript SDK)

For each scenario with `@anthropic-ai/sdk`, decide what the SDK throws before reading the answer.

**1. Code cancels an in-flight request.**

```typescript
const controller = new AbortController();
const pending = client.messages.create(
  {
    max_tokens: 1024,
    messages: [{ role: "user", content: "Hello, Claude" }],
    model: "claude-opus-5-6"
  },
  { signal: controller.signal }
);
controller.abort();
await pending;
```

*Answer:* `APIUserAbortError`, the result of aborting through the `signal` request option, which accepts an `AbortSignal`. Although neither a failed connection nor an error response caused it, a check for `APIError` still matches.

**2. Code calls `abort()` on a stream returned by `client.messages.stream()`.**

*Answer:* `APIUserAbortError` again, since both cancellation routes lead to the same class.

**3. The first attempt exceeds `timeout`, and the second succeeds.**

*Answer:* Nothing is thrown. An attempt that runs past `timeout` is retried, twice by default.

**4. All three attempts exceed `timeout` under default retry settings.**

*Answer:* `APIConnectionTimeoutError`. It extends `APIConnectionError`, so a handler for the broader class catches it too.

**5. The API answers with a 4xx status and no retry follows.**

*Answer:* A subclass of `Anthropic.APIError`, with the response's status in `status` and its headers in `headers`. The same family covers 5xx responses and failures to connect. Where no response exists, both properties are `undefined`.

**6. The SDK judges a non-streaming request too long and refuses it.**

*Answer:* `AnthropicError`, used when the SDK itself fails. It sits above `APIError` in the class hierarchy, which makes this the one error on the list that an `APIError` check is documented to miss.